**Q: My hash of a Claude project document doesn't equal the `md5` from the compliance metadata call. What exactly is that hash computed on?**

The `md5` value from `GET /v1/compliance/apps/projects/documents/{document_id}/metadata` in the Claude API is the MD5 of the document content encoded as UTF-8, written as lowercase hex. It matches the `content` field that the sibling endpoint `GET /v1/compliance/apps/projects/documents/{document_id}` returns. Check three things on your side. First, hash only the value of `content`, not the whole JSON response. Second, encode that text as UTF-8 before hashing. Third, format your digest as lowercase hexadecimal, because an uppercase string won't compare equal to the returned one.